`claude-office-inflight` is the on-device store where Claude for M365 keeps crash-detection records, one for each add-in pane that is running a tool call. The add-in normally deletes a record when its call ends. If an add-in that uses the same store next opens and finds a record from a call that began more than 10 minutes earlier, Office or the add-in usually closed during that call. The add-in then sends a usage event for the record, counts it in a metric, and deletes it.